Three tiers of the same lesson, one below proficiency level, one at it and one above it, can be produced from an existing lesson while the core content stays consistent across all three. Adjustments for specific student needs are part of the same work. The agent skill that does this in Claude for Teachers is `k12-lesson-differentiation`, found in the GitHub repository anthropics/k12-teacher-skills.